The `vault_ids` list on a Claude Managed Agents session (beta, header `managed-agents-2026-04-01`) can name more than one vault, each being a collection of stored credentials for third-party services. When several of those vaults contain a matching credential, the first vault with a match wins. For example, if two attached vaults each hold an MCP credential with the same `mcp_server_url`, the agent authenticates to that server with the credential from the first of them.